An operator of a Claude apps gateway may run their own proxy in front of a provider and want fixed header values delivered to that proxy. Claude Code 2.1.277 supplied a way to send these static headers. The mechanism is a map placed on the gateway's upstream, written as `headers:`, and adding it is optional.